**I assume the Wispr Flow connection for Claude only hands over meeting transcripts, and I'd still paste in my notes myself. Is that right?**

No, it covers more than transcripts. Connecting Wispr Flow lets Claude work directly with five kinds of content you capture there: recorded meetings, transcripts, scratchpad notes, calendar events and action items. Your scratchpad notes are part of that set, so there is nothing to paste by hand. The Wispr Flow listing in the Claude marketplace puts it this way: "No copy-pasting, no switching tabs. Just ask."